Receipts, order and shipping updates, password resets, magic links, verification codes, and booking reminders are transactional emails that one Claude marketplace plugin says it can draft. That list of message types comes from the claude.com listing for Transactional Email & Deliverability - Automations.app, a plugin with 8 skills for building transactional emails.